Priya builds an internal support tool on the Claude Agent SDK. Her settings screen lets staff switch models mid-conversation, and after one click the log shows:

```text
Model "Sonnet5" is not a recognized model id. Did you mean 'claude-sonnet-5'?
```

She worries the conversation is now broken. It isn't. This Claude Code error means the string given to the model switch can't be used as a model, so Claude Code declined the switch before sending any request, and the session carries on with the model it already had.

The message can show up in three situations: a call to the Agent SDK `setModel()` method, a switch made by an app that runs the Claude Code CLI on your behalf (the Desktop app, for example), and a model picked on a device connected through Remote Control. Priya's fix is to pass an alias or model ID such as `claude-sonnet-5`.